**As I understand it, Claude for Legal keeps AI governance and general regulatory tracking in two separate plugins. Is that so?**

Yes, they are separate. `ai-governance-legal` adds AI use-case triage against your team's registry, impact assessments across the regimes in scope, vendor AI review and reg-to-policy gap analysis.

General regulatory tracking is in `regulatory-legal`, which adds a regulatory feed watcher, policy diff, a gaps tracker and an NPRM comment-period tracker. Since Claude for Legal plugins are self-contained practice-area bundles, you install whichever of the two you need and run the cold-start interview for each one.